# Troubleshooting context size in a long-running Claude agent

These entries draw on the Python research agent in the Claude Cookbook context engineering notebook, published March 20, 2026.

**Symptom: the run stops near 200,000 tokens.**
Check the model's context window. Earlier models cap at 200K and would halt the agent there. Claude Sonnet 4.6 and Claude Opus 4.6 both provide 1M tokens, which lets the same workload go on. The notebook's loop catches `anthropic.BadRequestError` around the API call and records that the limit was hit.

**Symptom: context climbs every turn and never drops.**
This is expected when no `context_management` configuration is passed. The notebook's unmanaged baseline fired no context events at all, so its last measurement, 335,279 tokens, was also its highest. To see whether an edit was applied on a turn, the loop inspects `response.context_management.applied_edits`.

**Symptom: an early file's contents are missing while recent ones remain.**
Tool-result clearing, which replaces old tool output with placeholders, has probably fired. Its `keep` value is the number of most recent tool uses whose results stay in context; results from before that window are cleared. A clearing leaves alone any call made on its own turn or afterward.

**Symptom: the list of cleared files looks wrong.**
The notebook builds that list by walking the assistant messages, gathering `tool_use` blocks in order as `(turn, name, path)` tuples in `tool_use_seq`, and splitting those that precede the final clearing:

```python
last_clear_turn = clearing_events[-1]["turn"]
seq_before = [t for t in tool_use_seq if t[0] < last_clear_turn]
cleared = seq_before[:-keep]
surviving = seq_before[-keep:]
```

Only the last clearing event sets the boundary. If the session had several clearings, files that were cleared and then re-read may be misclassified, so count the clearing events before relying on the output.